`advisor_20260301` is the `type` string that declares the advisor tool in a Claude Messages API `tools` array. The tool is in beta (header `advisor-tool-2026-03-01`) and lets an executor model, which does the work, consult a stronger advisor model. Two more strings are mandatory: `name`, fixed at `"advisor"`, and `model`, the advisor's ID. The advisor-specific options `max_uses`, `max_tokens` and `caching` may all be left out.

```json
{
  "type": "advisor_20260301",
  "name": "advisor",
  "model": "claude-opus-5-6"
}
```